How much history should a client delete once a summary comes back? The count is whatever was submitted for summarizing. If the user and the model exchanged four more messages while the summary was being written, those four stay as they are, thinking blocks included, and their thinking continues to verify. The submitted messages are deleted in full, with no piece of them carried forward. This rule governs the swap to a `compaction` block in Claude API on-demand compaction (beta `compact-2026-09-04`).